**Matching security effort to the deployment**

A single developer on a laptop and a company handling customer data across multiple tenants face different security requirements, even when both run the same agent. The maximum level of protection isn't needed in every case. For Claude Code and the Agent SDK, the available measures start with the security features built into Claude Code and extend to hardened production architectures, which add isolation, credential management, and network controls.